On a handheld scanner app for stage-lighting crews, a left swipe should show the earlier page of agent sessions. The developer searches the Claude SDK's list iterator for a rewind option and finds none.

Auto-pagination in the Claude SDKs is forward-only: it follows `next_page` and never moves back. Going back a page is manual. Read `prev_page` from the current response and send it as the `page` parameter yourself:

```
GET /v1/sessions?page=<prev_page value>
```

Two conditions shape the screen. First, `prev_page` is `null` on the first page, which is the signal to disable the left swipe. Second, `GET /v1/sessions`, part of the beta Sessions API for Claude Managed Agents, is the only endpoint that returns `prev_page`, so the same technique will not carry over to other Claude API lists in the app.